**Managed source problems that still let Claude Code launch**

Claude Code sometimes starts even though a managed source supplies nothing usable. It carries on without a source when the file, profile or registry value doesn't exist. It reads an empty JSON object, `{}`, when the managed settings file has no content. And it downgrades a bad value to a notice, visible in `/status` and in `claude doctor`, when that malformed value lives in the registry key a user can write to, HKCU.